**Get Cost By Dimension (Claude API, beta)**

Get Cost By Dimension is a beta analytics endpoint of the Claude API, called with `GET /v1/organizations/analytics/cost`. It reports what an organization spent, in USD, across a date range and breaks that cost out by dimension, such as model or product. The report covers all cost in the range. Spend that can be attributed to a seat user and spend that cannot are both included, so the figures are not limited to seat users.